The page claude.ai/move-claude-science adds work from the standalone Claude Science app to Claude. On the computer where the app was used:

1. Quit the app if it's open. Closing its window isn't enough.
2. Open claude.ai/move-claude-science and check that the signed-in Claude account and organization are the intended destination.
3. Choose the **orgs** folder inside the Claude Science folder.
4. Choose the projects to add, and review what comes with them.

A copy is uploaded to the Claude account, and the originals stay in place. On Team and Enterprise, an admin may need to allow this first.